**Onboarding note: the order in which we touch the Claude model string**

Welcome to the platform team. You will be asked to cut Claude API spend, and changing models will look like the obvious move. We hold it until the end on purpose. The model sets the ceiling on intelligence, so caching, token hygiene, batching and the other levers that leave the ceiling alone are worked first.

One situation changes that order. A project with an eval, improving one change at a time and keeping or reverting each (a hillclimb loop), can explore model and effort combinations early. Effort is the setting that exchanges cost for intelligence, and an eval can reveal that a stronger model at lower effort is the cheaper pairing. With no eval, nobody can see that case, and a swap remains the riskiest edit available.

When model selection does come up, look forward before looking down. If a service sits a generation or two behind the current model of its tier, the upgrade may be the cheapest lever; Anthropic's published runs often found the new model at lower effort to be the cheapest upgrade. Measure it, because counterexamples exist. Claude Fable 5.2 at its default effort cost more per solved task than Claude Fable 5.1 on a coding benchmark, and on one research benchmark it was cheaper per task with a lower score. An upgrade is also a migration: handle the breaking changes, repeat the prompt audit (the review of prompts, skills and tool descriptions), and sweep effort again from the new model's default.

Stepping down follows. Sweep effort on the current model; only if `low` passes the eval do you drop one tier and sweep downward from its default, a notch at a time. If no cheaper tier remains, report that the lever is exhausted.